How do people improve at using Claude as time passes? Anthropic studies that question with a dataset of more than 50,000 conversations, measured on 11 behavioral indicators of AI fluency. Three surfaces are covered. Chat supplied the first data, and Claude Code and Claude Cowork were added afterward. The research that collects and reports these results is called the AI Fluency Index.